Scheduled messages, auto-responses, data collection and report generation are what Zoom Team Chat automation can cover. When the goal is instead an LLM-powered assistant, database queries, integration with an external API, or file/image sharing, the use case is classed as an integration. These two lists, automation and integrations, appear among the common use cases in the `build-zoom-team-chat-app` skill of the Zoom plugin, found in the `partner-built` directory of `anthropics/knowledge-work-plugins`.